**`/reload-plugins` in `-p` mode, the Agent SDK, and the desktop app**

`/reload-plugins`, the Claude Code command that reloads active plugins without a restart, is also available in non-interactive mode (`-p`), the Agent SDK, and the desktop app. This requires Claude Code v2.1.260 or later. Two limits hold there. The command runs only on input typed directly into the session, and it doesn't apply changes to plugin MCP servers.